# Questions from a mixed-platform rollout of Claude Desktop on 3P

**What does "3P" mean, and how is it different from the standard app?**
Claude Desktop on 3P, short for third-party inference, runs on the inference provider or bootstrap server in your organization's configuration. Standard Claude Desktop has users sign in to claude.ai.

**Which setting stops users from switching between them?**
The key is `deploymentMode`, which accepts `3p`, `1p` or `any` and is set in the managed source. That source is an MDM profile on macOS, a registry policy on Windows, or `/etc/claude-desktop/managed-settings.json` on Linux. Claude Desktop 4.16336.0 is the first version that supports it.

**Can I add the key to every Linux device today?**
Only to those already on 4.16336.0 or later. To an older Linux build, `deploymentMode` is an unrecognized key. Update a device first, then add the key to that device's file.

**Is `3p` enough to keep users off claude.ai?**
It is enough only when the same managed source also sets a connection, such as an inference provider or bootstrap keys. Without one, the app opens standard Claude Desktop.

**Do organization plugins travel inside the profile?**
They are deployed next to it. Push the plugin bundles to each device's org-plugins directory alongside the configuration profile. The step is optional and matters only to organizations that distribute plugins.

**When do users get newly pushed plugins?**
Claude Desktop picks them up the next time it launches.